Placing another `bwrap` or `socat` first on `PATH` no longer decides which one Claude Code's sandbox starts on Linux. Version 2.1.346 changed the sandbox to start the system's copies regardless, and the changelog marks this as breaking. To choose programs other than the system's, use the managed settings `sandbox.bwrapPath` and `sandbox.socatPath`.